**A team nobody asked for**

Last month Chidi tried out an experimental setting and forgot about it. Today he asks Claude to look through his accounting app's import code, and the helper that Claude delegates to starts up as an independent team member, although he never mentioned teamwork.

The forgotten setting is `CLAUDE_CODE_EXPERIMENTAL_AGENT_TEAMS=1`, which enables agent teams in Claude Code; they are experimental and disabled by default. A subagent normally works within a single session and returns a result to its caller, whereas a teammate is fully independent and messages other teammates directly. While agent teams are enabled, any subagent that Claude names in the lead's session (the session coordinating the team) launches as a teammate. Claude can name subagents on its own, so this can occur during delegation that Chidi never framed as team work. Setting the variable to `0` makes named subagents launch as subagents again.